Alert triage and code migrations are the two larger changes that an AI-native software development lifecycle brought to security monitoring, by Deputy CISO Jason Clinton's July 2026 account. They sit beside programs he calls standard practice, in which Claude has a large role: regular scans for vulnerabilities in dependencies, secrets, supply chain, cloud posture and containers, red team simulated attacks, and a public bug bounty. Together these belong to the Monitor stage at Anthropic, after code reaches production.